**Tool runner and structured output helpers for PHP**

PHP developers looking for helpers for structured output on messages, or for a tool runner, got both on 2026-03-16, with the tool runner released as a beta. That date also marked general availability for `thinking-display-setting`, the thinking display setting. The release that carried these three changes was 0.7.0 of the Anthropic PHP SDK.